A freelance web developer, Jonas, is about to quote on a client's project. He wants a TypeScript script that surveys the code through a helper unable to edit files or run commands.

The TypeScript Claude Agent SDK offers a tool-restricted subagent for this. A subagent is a separate agent instance that Claude invokes through the `Agent` tool. Jonas imports `query` from `@anthropic-ai/claude-agent-sdk` and defines the subagent as a plain object under `options.agents`, with `description`, `prompt`, and `tools`:

```typescript
import { query } from "@anthropic-ai/claude-agent-sdk";

for await (const message of query({
  prompt: "Analyze the architecture of this codebase",
  options: {
    allowedTools: ["Read", "Grep", "Glob", "Agent"],
    agents: {
      "code-analyzer": {
        description: "Static code analysis and architecture review",
        prompt: "Identify patterns and suggest improvements without making changes.",
        tools: ["Read", "Grep", "Glob"]
      }
    }
  }
})) {
  if ("result" in message) console.log(message.result);
}
```

Because Edit, Write, and Bash are absent from `tools`, `code-analyzer` is read-only.